**`server_tool_use` and `mcp_tool_use` blocks with no result**

On the Claude Messages API, a `server_tool_use` block records a server tool call and an `mcp_tool_use` block records an MCP connector call. Either can arrive with no result: no later block in the same response carries the block's `id` as its `tool_use_id`. The API runs that call when you send the next request. In a conversation with async tools (slow custom calls answered first with `status: "running"`), the response's `stop_reason` decides what the application sends. The cases are `pause_turn`, `tool_use`, and any other value, such as `max_tokens`.